# Decision guide: reading the Auto mode server row in Claude Code

Behind an LLM gateway, the **Auto mode server** row in Claude Code's `/status` output shows whether auto mode's server-side checks reach the session. Take two readings on Claude Code v2.1.345 or later, since earlier releases can overlook changed tool-use IDs. In the affected developer's usual shell, run `claude --permission-mode auto` through the gateway, read the row before the first prompt, have Claude run a shell command, and read it once more. Then act on what you saw.

| What you see | What to do |
| :- | :- |
| `Disabled` from the start | Requests are going out without the checks. For this test session, remove `CLAUDE_CODE_AUTO_MODE_SERVER=0` from settings files and the shell. If the gateway accepts beta features, remove `CLAUDE_CODE_DISABLE_EXPERIMENTAL_BETAS=1` as well. |
| The value contains `not offered here` | The session can't get the checks. Contact support. |
| The value contains `not offered for this model` | The session uses an older Amazon Bedrock model. Move to a model or inference profile that auto mode supports. |
| `Enabled` twice, yet the session shows `auto mode's check had no usable answer` or `gave no verdict` | Look for timeouts or buffering that truncate responses, then for anything rewriting the response body. A cause outside the gateway, such as a hook, is also possible. |
| The value turns to `Disabled` or `Not reaching this session` after the reply | Compare a logged request and its response on both sides of the gateway. |

The last case has a second suspect. If `/status` lists a **Proxy** row and that proxy inspects HTTPS traffic, it can strip fields the checks depend on. Ask the proxy's owner to compare the request on either side of it.